**Asking Claude Code about Python type problems**

To find out whether Python code has type problems, a Claude Code user can simply ask. Requests such as "what type issues are in my Python code" or "check this file for type errors" are the suggested way to make use of a type checker added by a marketplace plugin. Both wordings appear in the usage instructions for Pyright LSP, which must be installed first and which relies on Microsoft's Pyright checker.